**Comparison: Three Routes to a Prototype**

Nate Parrott, the Anthropic product designer who built Claude Design, described three ways of getting from an idea to a design in his July 24, 2026 account of the tool's origins.

| Approach | What the designer does | Parrott's assessment |
|---|---|---|
| Traditional design tools | Mocks up every state of every screen and wires them together by hand | This is the work a click-through prototype requires in these tools |
| His first, text-based attempt with Claude | Copies output into Claude, adds screenshots and asks it to design a feature | "The results weren't good." |
| The internal prototype that became Claude Design | Hands Claude the assets and says "make it work" | Product designers picked it up immediately for interactive prototypes |

The second route came from treating design the way Claude Code's terminal treats everything, as text. After it disappointed him, Parrott spent a month or so on a side project looking for ways to improve Claude's design output.

The third route combined HTML output with brand knowledge. Parrott holds that product design depends on knowing the product and brand, so he spent a while turning Anthropic's fonts, colors, assets and principles into prompts. As a result, what the prototype produced from his typed prompt followed the Anthropic brand guide. He packaged this as a small internal prototype and shared it with the team, and Anthropic's product designers adopted it for interactive work.

Sharing is also built in. Each artifact that Claude Design delivers comes with a link, which can be passed along the same way as a doc.